`GET /rest/api/3/worklog/updated` returns the IDs of Jira Cloud worklogs that changed since a given timestamp. A worklog is an entry of time logged on an issue. The jira-api skill in Anthropic's claude-tag-plugins repository describes this endpoint as meant for incremental sync. For one specific worklog, the Jira Cloud REST API uses a path under the issue, where `GET` reads the entry, `PUT` edits it and `DELETE` removes it.

```
GET /rest/api/3/worklog/updated
GET/PUT/DELETE /rest/api/3/issue/{keyOrId}/worklog/{id}
```